Use Get project details with a suitable key when the last Delete project call on a project in claude.ai's new projects experience (`is_coordinated: true`) returned something other than 200. The key has two requirements: it holds the read scope, `read:compliance_user_data`, and it covers the project's organization. The delete scope, `delete:compliance_user_data`, is granted separately from the read scope when a Compliance Access Key is created. A 200 from the delete needs no such check. Both endpoints are part of the Compliance API for Claude Enterprise organizations.